**Lumia Security and the Claude Compliance API**

Lumia Security is one of the security platforms that have built an integration on Anthropic's Claude Compliance API, the API that gives security and compliance tools access to Claude activity. Lumia analyzes Claude Enterprise conversations, files, and session transcripts against policies that are specific to the organization and written in natural language. It detects sensitive-data exposure, risky behavior, and policy violations, which supports security investigations and compliance oversight. The integration is available in beta, and general availability is planned for December 2026.